**Our chat UI shows tokens as they arrive. Does that rule out the cheap cache-refresh trick on Claude Fable 5.2?**

Not at all. The trick you mean is the prompt cache keep-alive: re-sending the previous request with `max_tokens: 0` before the entry expires. The catch is that `stream: true` is rejected together with `max_tokens: 0`, so that one request has to go out unstreamed.

Doing so costs nothing. The cache matches on the prompt prefix, and streaming is a transport option that isn't part of that prefix. An unstreamed keep-alive therefore refreshes the same entry that your streamed requests use. Keep streaming for real user turns and switch it off only for the refresh. This holds for Claude Fable 5.1 as well.